**Can I keep the existing External Storage while I switch KMS keys?**

*We wrote our own IAM roles for an Amazon S3 bucket under Enterprise Frontier Safeguards (beta). I'd like to edit policies in AWS and leave the registration alone.*

No. For roles created with your own tooling, the switch begins and ends with the registration, which the Claude Admin API calls External Storage:

1. Delete this External Storage.
2. Let every role except `media-erasure` use the new key, including in the `transcripts` and `review` roles' write conditions.
3. Let Amazon S3 call `kms:GenerateDataKey` in the new key's policy.
4. Set the bucket's default encryption to the new key by its key ARN.
5. Register the bucket again and activate it.

With fixed role names such as `anthropic-efs-ingest`, create a new bucket with the setup file instead.